Three leaf workers per agent, with `Write` granted to only one of them: that pattern holds across all ten managed-agent templates that Anthropic publishes for financial services. A leaf worker is a subagent called by the template's orchestrator. Four templates belong to the financial-analysis vertical (`model-builder`, `gl-reconciler`, `kyc-screener`, `month-end-closer`), two to equity-research (`market-researcher`, `earnings-reviewer`), two to private-equity (`valuation-reviewer`, `statement-auditor`), one to investment-banking (`pitch-agent`) and one to wealth-management (`meeting-prep-agent`). They are found in the `managed-agent-cookbooks` directory of the `anthropics/financial-services` GitHub repository.